**Finished or cut short? Comparing two endings of a Managed Agents turn**

An application that reports "task complete" whenever a Claude Managed Agents turn ends will sometimes be wrong. A turn can end because the agent finished, or because the client sent `user.interrupt`, the event meant for "stop", "nevermind" and "cancel" commands.

| | Agent finishes | Client interrupts |
| --- | --- | --- |
| Work | Ends on its own | Halts mid-task |
| `stop_reason` | `end_turn` | `end_turn` |
| Active outcome | No interrupt mark | `span.outcome_evaluation_end.result: "interrupted"` |

The second row is the trap. The platform has no stop reason reserved for interruptions, so a drain loop (code that reads the stream until the turn ends) needs a record of its own. In TypeScript:

```ts
let interruptSent = false;

async function cancel(sessionId: string) {
  await client.beta.sessions.events.send(sessionId, {
    events: [{ type: 'user.interrupt' }],
  });
  interruptSent = true;
}
```

The interrupt skips ahead of pending user messages and drives the session to `idle`. The third row applies only when an outcome, the rubric-graded loop begun by `user.define_outcome`, is active.

From the agent's side, the interrupt has no content. It is not presented as a message, so the agent receives no reason for the halt and no new direction. A separate `user` event sent afterward explains what to do instead.

None of the right-hand column holds for a session paused at its budget (`stop_reason: budget_reached`). There the interrupt is accepted and ignored: it is never persisted, the session does not change, and the outcome is not marked `"interrupted"`. The flag above records only that an interrupt was sent, so the loop should also check for a budget pause.